**Q: I'm tired of retyping my API key for Claude Code every time I open a terminal on my Mac. How do I make it stick? And is it different on my Linux box, which runs bash?**

Append the export line for `ANTHROPIC_API_KEY` to your shell's configuration file, then reload that file. For zsh, the default shell on macOS:

```bash
echo 'export ANTHROPIC_API_KEY="your-api-key-here"' >> ~/.zshrc
source ~/.zshrc
```

For bash, the file is `~/.bash_profile`:

```bash
echo 'export ANTHROPIC_API_KEY="your-api-key-here"' >> ~/.bash_profile
source ~/.bash_profile
```

A permanent key outranks any subscription login in Claude Code, so usage will be billed at API pay-as-you-go rates to that key's account. Forgetting about a key saved in a shell configuration file is a common mistake.